Two practices improve a contract review draft in Claude Cowork. The first is adding an example to match: drop a review you like into the working folder, and Claude follows its structure and voice. The second is asking Claude to flag uncertainty by adding "flag anything you're not confident about" to the prompt, which tells you where to look first when you go through the draft.